**The beta namespace, language by language**

The beta namespace of the Claude client SDKs is the entry point for Claude API calls that have beta (experimental) features enabled. Its base spelling is `client.beta`, as used in Python, and five languages write it differently:

| SDK language | Namespace |
| --- | --- |
| C# | `client.Beta` |
| Go | `client.Beta` |
| Java | `client.beta()` |
| Rust | `client.beta()` |
| PHP | `$client->beta` |

C# and Go capitalize the name, Java and Rust add parentheses, and PHP uses arrow syntax.